`IZoomVideoSDKAudioHelper` is the audio helper of the Zoom Video SDK for Linux, returned by `getAudioHelper()` on the SDK object (`video_sdk_obj` below). The Zoom plugin's Linux guide in anthropics/knowledge-work-plugins shows five of its calls. They start audio, stop it, mute it, subscribe for raw data callbacks, and unsubscribe.

```cpp
IZoomVideoSDKAudioHelper* audio = video_sdk_obj->getAudioHelper();
audio->startAudio();
audio->stopAudio();
audio->muteAudio(true);
audio->subscribe();    // For raw data callbacks
audio->unSubscribe();
```